An event ticketing startup manages agents on Amazon Bedrock with Terraform. One morning a run fails with `Cannot tell whether the resource exists`, and a teammate proposes deleting the resource from Terraform's records to clear the message.

That shortcut should wait. On Claude Managed Agents on Amazon Bedrock, the Anthropic Terraform provider raises this error when the account lacks Claude Managed Agents in `aws_region`, or when the Bedrock project doesn't exist. The resource stays in state, and the recovery starts with two arguments:

```hcl
provider "anthropic" {
  platform       = "bedrock"
  aws_region     = "us-east-1"
  aws_account_id = "123456789012"
  workspace_id   = "proj_01AbCdEf23GhIj"
}
```

1. Check `aws_region`.
2. Check `workspace_id`, which names the project: `default` or an ID starting with `proj_`.
3. Run the same command again.

`terraform state rm` is appropriate only if the resource is gone.